Anthropic's developer tools and docs let GitLab's engineers build AI features without needing machine learning expertise, according to GitLab Principal Engineer Jessie Young. In Anthropic's customer story on GitLab, Young said: "The tooling Anthropic provides us is approachable for somebody who doesn't have a machine learning background." Young continued: "Anthropic's developer tools and docs enable us to have dozens of people with more traditional software engineering backgrounds work on AI features."